Commuter alerts for a city transit app are written by Claude Sonnet 5.5. Short delay notices skip reasoning, and longer disruption summaries use whatever intensity the model picks by default. After an upgrade to the newest Sonnet, the short notices return errors and the summaries need a second look.

Claude Sonnet 5.6, the current Sonnet, differs from Claude Sonnet 5.5 on both points. Thinking can't be turned off, and this setting now returns a 400, so it must be removed:

```
thinking: {type: "between_tools"}
```

Default effort is `medium`, down from `high`, so the summaries need `high` set explicitly to keep that level.

The budget doesn't shift. Claude Sonnet 5.6 costs the same $2 input and $10 output per million tokens, with cache reads at $0.10, and offers 1M context and 128K max output.